Before any data is gathered for a client review, Claude needs to know who the review is for and what period it spans. If an advisor leaves out either the household identifier (a name, an email address or both) or the timeframe, Claude is instructed to request both first. Quarterly is the fallback when the advisor has no preference among quarterly, annual and ad hoc. Meeting date/time and particular topics are optional and raised only when ambiguous. These input rules come from the `pre-meeting` skill in Anthropic's Claude for Financial Advisors plugin.